**Ravio in the Claude marketplace**

Ravio is a listing in the Claude marketplace that carries the tagline "Compensation data you can trust, directly in Claude." The listing covers the Ravio MCP, the connection that lets Claude work with Ravio's compensation data inside a conversation.

The data consists of compensation benchmarks, the reference figures against which a company can compare its pay. According to the listing, Ravio supplies People and Reward teams with trusted benchmarks built from live employee records. Those records are synced directly from companies' own HR systems, and Ravio states that a transparent methodology stands behind every insight.

The listing describes two bodies of information that the Ravio MCP brings to Claude. One is Ravio's benchmark data. The other is the user's own pay and salary bands, meaning the pay ranges that the user's company has set. Ravio describes the connection between Claude and this data as secure.

Four example tasks show what the connection is meant for. Ravio says that a user can price a role, find flight risks across a team, model band scenarios, or draft an offer letter for a top candidate, and that all of this can take place in one conversation.

Access is limited by both plan and role. The Ravio MCP requires a paid Ravio plan, and on that plan the user must hold one of four roles: Admin, HR, Market Analyst, or Recruiter.